Rafael has written a script that screens shell commands for a Claude Code plugin, and he wants proof that it works before his colleagues install it. He does not need a live session for that. The plugin-dev plugin's hook-development skill (anthropics/claude-plugins-official) shows, in its advanced reference, how to unit test a hook script: pipe sample JSON input into it, then check the exit code `$?`.

```bash
# test-hook.sh
#!/bin/bash

# Test 1: Approve safe command
result=$(echo '{"tool_input": {"command": "ls"}}' | bash validate-bash.sh)
if [ $? -eq 0 ]; then
  echo "✓ Test 1 passed"
else
  echo "✗ Test 1 failed"
fi

# Test 2: Block dangerous command
result=$(echo '{"tool_input": {"command": "rm -rf /"}}' | bash validate-bash.sh)
if [ $? -eq 2 ]; then
  echo "✓ Test 2 passed"
else
  echo "✗ Test 2 failed"
fi
```

In this example `test-hook.sh`, the safe command `ls` piped to `validate-bash.sh` should exit 0, which means approve. The dangerous command `rm -rf /` should exit 2, which means block.